**QuickNode endpoint and chain tools**

QuickNode's connector for Claude, a marketplace plugin for blockchain infrastructure management, includes four tools for managing endpoints and one tool for chains. The endpoint tools are named for listing, getting, creating and deleting, and the chain tool is named for listing:

```
list-endpoints
get-endpoint
create-endpoint
delete-endpoint
list-chains
```

These five names appear among the tools on the QuickNode page in the Claude marketplace.